Someone who has just set up Claude Code can start with work already at hand in the current repository. An unreliable test suits the request "The test in [file] is flaky — figure out why and fix it". Unfamiliar code calls for "Walk me through how [module] handles [X]". Changes not yet pushed fit "Look at my working diff and tell me what's risky before I push". Real names go where the brackets are. These are the starter prompts offered in the Claude Code communications kit's announcement email.